**`reveal_token` and `rotate_token` on tunnels (Anthropic Rust SDK, beta)**

`reveal_token` and `rotate_token` are the two methods on `client.beta().tunnels()` in the Anthropic Rust SDK that handle a tunnel's token. Both send an HTTP `POST` to a path below the tunnel's ID, and this includes `reveal_token`, which is not a `GET`. Awaiting either one returns `BetaTunnelToken`, a different type from the `BetaTunnel` returned by the accessor's `create`, `retrieve` and `archive` methods.

```text
client.beta().tunnels().reveal_token(TunnelRevealTokenParams)
    POST /v1/tunnels/{tunnel_id}/reveal_token  -> BetaTunnelToken
client.beta().tunnels().rotate_token(TunnelRotateTokenParams)
    POST /v1/tunnels/{tunnel_id}/rotate_token  -> BetaTunnelToken
```